The openshell-policy `ISSUES.md`, in the anthropics/claude-quickstarts repository, carries two unnumbered entries alongside its eight numbered NVIDIA OpenShell issues. The first concerns binary rules extending to child processes, which the file marks as not an issue. The second concerns sandbox JWT expiry, which the file marks as not yet re-checked on OpenShell 0.1.2, the version on which the numbered issues were seen unless marked otherwise.